**Multiple repositories in a Claude project**

Claude's GitHub integration supports multiple repositories in a single project, the workspace where a set of chats share background documents. Adding several repositories gives Claude broader context for your development questions. The condition is size: the content you select must fit within Claude's context window. As with any repository content, the project has to be private, meaning not shared with other people.